Ten or more hours of iterating with other AI tools was what some users had spent to get a passable website, according to an Anthropic case study. The same users found that one prompt was enough on a different platform, where the study counts more than a million users who had built sites. That platform is Rocket (Rocket.new), a Claude-powered website generator from India.